Lucia runs a mixed fleet of Windows, Linux, and Mac machines at a university. She wants to push a newly available Claude Desktop setting tonight, but a third of the devices are still on an older release. Her instinct is that old versions will simply skip a setting they don't know.

That assumption isn't safe everywhere. The correct order is to update Claude Desktop on a device first, and then add a managed configuration key that its earlier version didn't recognize. What an earlier version does with an unrecognized key differs by platform. On Windows and Linux, depending on what else the policy or file holds, the key can turn off settings from the in-app configuration window, the Enterprise Admin Console, or a bootstrap server, including the connection. On macOS, Claude Desktop doesn't see the key and keeps its settings.